**Calling Create Action URL with curl on the Claude API**

Create Action URL, an endpoint of the Claude API's beta user profiles API, can be called with curl at `api.anthropic.com` to create an enrollment link for a user profile's end customer. `$USER_PROFILE_ID` holds the profile's ID and `$ANTHROPIC_API_KEY` holds the API key.

```bash
curl https://api.anthropic.com/v1/user_profiles/$USER_PROFILE_ID/action_urls \
    -H 'Content-Type: application/json' \
    -H 'anthropic-version: 2026-10-21' \
    -H "Authorization: Bearer $ANTHROPIC_API_KEY" \
    -d '{
          "action": {
            "type": "enroll_end_user"
          }
        }'
```